**Is the Ultralytics YOLO plugin for Claude just one big skill?**

No. The Ultralytics YOLO plugin in the Claude marketplace includes eight separate skills: platform-cli, yolo, yolo-datasets, yolo-export, yolo-inference, yolo-models, yolo-training and yolo-tuning. One of them, yolo, is a broad skill described as being for any task involving Ultralytics Platform, the `ultralytics` Python package or the `yolo` CLI. The platform-cli skill deals with operating Ultralytics Platform from a terminal, script or app code. The remaining six each take a narrower area: datasets, exporting models, running inference, choosing models, training, and tuning.